**One Turn, Three Emails: A Timeline of the Go Tool Runner**

Suppose an application built on the Anthropic Go SDK uses `BetaToolRunner`, the beta helper that automates the tool use loop through the `toolrunner` package. It offers Claude a `send_email` tool, and in a single turn Claude asks to email three addresses. The user is willing to contact two of them.

1. **Claude requests the calls.** The assistant message holds three requests for `send_email`.

2. **The runner executes them.** The Go runner always runs the tools that were requested. The loop your code wraps around it has no way to veto one. Editing `runner.Params` at this moment does not help either: the edit shapes later requests only, and these three calls still go ahead.

3. **The handlers start.** A handler is the Go function you registered for the tool. Handlers belonging to one turn run concurrently, so an approval check such as `approved(input.To)` may be executing for all three addresses at once. It has to be written to tolerate parallel calls.

4. **Each handler decides.** The top of the handler, ahead of any sending, is where approval gets enforced. Two handlers pass the check and send. The third returns an error straight from the check, so its sending code is never reached.

5. **The runner records the turn.** It appends the assistant message and the tool results to the conversation.

6. **Claude reads the outcome.** The refused call shows up as an ordinary failure: a `tool_result` carrying `is_error: true`, produced from the error that the third handler returned.

Step 4 is the only point in this sequence where the application's code can stop one of the requested emails.